**Which switch do I flip in Google Cloud so my Cloud Run service starts getting identity tokens for the Claude API?**

There is no switch. Google automatically issues identity tokens to any workload that has a service account attached. For Workload Identity Federation (WIF) to the Claude API on Cloud Run, Cloud Functions, App Engine, or Compute Engine, the Google-side work is attaching a dedicated, user-managed service account to the service or instance. On Cloud Run:

```bash
gcloud run deploy my-service \
  --service-account inference-worker@my-project.iam.gserviceaccount.com
```

After that, the metadata server hands the workload a signed identity token whenever it asks, and the workload exchanges it for a short-lived Claude API access token. GKE differs slightly, since Google-signed tokens there involve Workload Identity and a service account binding.